**Devices where the standard Claude Desktop on 3P package must stay**

An administrator may find that access to a user's profile is denied, or that the profile container isn't attached, so the profile can't be examined. That alone rules out removing the standard package of Claude Desktop on third-party (3P) in favor of a same-version offline package, and the next move is to contact the Anthropic representative. Older Windows releases, such as Windows 10, are handled identically. The condition there is a Windows build number below 22000.